**Adding files, images and one-off MCP servers to Claude Code**

Putting a file straight into Claude's context became a matter of @-mentioning it on April 21, 2025. From the same date, image files could be dragged into the Claude Code prompt or copied and pasted there. Users who wanted a one-off MCP (Model Context Protocol) server could start one with `claude --mcp-config <path-to-file>`. These three abilities were all part of Claude Code 0.2.75.